**Which headers carry `2026-10-21` and `experimental-claude-tag-2026-10-21`**

The values `2026-10-21` and `experimental-claude-tag-2026-10-21` appear in the example curl request that retrieves a Claude Tag Bundle's GitHub repositories from the Claude API:

```bash
-H 'anthropic-version: 2026-10-21' \
-H 'anthropic-beta: experimental-claude-tag-2026-10-21'
```

The plain date is sent in `anthropic-version`, whose type is string. The longer value is sent in `anthropic-beta`, whose type is an array of AnthropicBeta. The beta Get Bundle Repositories endpoint marks each of these two headers as optional.